**How to get and use the 1Password connector with Claude Duet**

These steps cover access to the 1Password connector from the Claude marketplace and the approval of login requests once it is connected to Claude Duet.

1. **Join the waitlist.** The connector is in early access with the Claude Duet research preview. Access comes through the Claude Duet waitlist at https://claude.com/product/claude-duet.

2. **Check the account type.** The connector works with US 1Password Individual and Family accounts (1Password.com). Confirm that the account in question is one of these.

3. **Check where the logins are kept.** The connector works with logins in the Personal or Private vault of the 1Password account. Confirm that the login a task will need is saved in that vault.

4. **Read each request.** Every login request from Claude Duet needs the user's approval, and the decision is made in 1Password. The request shows which site Claude Duet wants to sign in to.

5. **Choose or deny.** After seeing the site, the user has two options: pick the login that Claude Duet can use, or deny the request. Approval is given request by request, so a later sign-in that Claude Duet asks for comes back to the user for another decision in 1Password.